A bird-sighting digest began as sessions created by hand with a spending cap. The maintainer is now moving it to a deployment, which starts the sessions for her, and wonders whether the cap needs a new format.

It does not. Managed Agents (beta) uses one `budget` object for sessions and deployments: `"type": "limit"` plus `max_list_cost`, which holds `amount` in US cents and `currency`. Her existing $1.25 cap carries over unchanged:

```json
{
  "budget": {
    "type": "limit",
    "max_list_cost": { "amount": "125", "currency": "USD" }
  }
}
```

A deployment accepts this object on both create and update, and copies the cap onto every session it starts. Timing matters when she edits it later: an updated deployment budget reaches only sessions started afterward. A digest that is already running keeps the cap it started with, unless that session's own budget is changed through a session update.